**Most of the people in our MCP Working Group happen to work at my company. Can we just hold some of the group's meetings internally and fill everyone else in later?**

No. SEP-2149 (MCP Group Governance and Charter Template, Final, created 2025-01-15) requires every meeting of a Model Context Protocol Working Group or Interest Group to be open to all community participants. Closed meetings and organization-internal meetings are both ruled out, whatever format or frequency the group uses.

Notice is required too: each meeting must be published on meet.modelcontextprotocol.io at least 7 days before it takes place. If your colleagues want to meet as the group, list the session there a week or more ahead and let anyone from the community attend.